During a design review, Ingrid, who leads a team maintaining a Model Context Protocol (MCP) gateway, asks an obvious question: why not let clients choose between opening a lasting session and sending self-contained requests?

The authors of SEP-2575, the Final MCP proposal created 2025-06-18 that makes MCP stateless by default, considered exactly that. The alternative kept the stateful initialization handshake but made it optional. They rejected it because two parallel interaction models would dramatically increase complexity: servers and clients would have to build, test and maintain two separate logic paths, enlarging the surface area for bugs. An optional handshake would also violate the principle of having one clear, obvious way to perform a core function.

The proposal made a clean break and removed `initialize` and `notifications/initialized` outright. Ingrid's team treats SEP-2575 as the historical rationale and the current MCP specification as the authority.